**Q: Finance wants our Anthropic costs broken down by claude.ai Project. Can the C# SDK do that, or do I have to add it up myself?**

The reports can do the grouping for you. In version 13.20.0 of the Anthropic C# SDK, released on 2026-12-10, the usage report and the cost report both gained filtering and grouping by claude.ai Project. That release added the same two operations for Project tags, so the reports can be narrowed to a tag or split out by tag as well as by individual Project. Support for Project tags in the Admin API arrived in 13.20.0 too. If your app uses an earlier version of the `Anthropic` package, upgrade to 13.20.0 or later to get these options.